A team lead hesitates to give his programmers a new coding assistant because he expects weeks of setup. Anthropic's case study of Mintlify, a developer documentation platform, describes a different experience with Claude Code. It required no implementation: Mintlify's engineers installed it and began using it the same day, with a minimal learning curve because it integrates directly into existing development workflows. They applied it to implementing features, refactoring legacy code, debugging complex issues and writing tests. The case study said Claude Code proved particularly valuable for framework migrations and for helping engineers understand unfamiliar parts of the codebase. It gave one timed example: an authentication system refactor estimated at 3-4 days of work was completed in 6 hours.